**`otlpContentCapture` set to `[]`**

The `otlpContentCapture` key, deployed to a device with the value `[]`, makes Cowork sessions that run on that device carry no content in their OpenTelemetry events, only metadata. The value is the two characters of an empty list, because Claude Desktop reads an empty string as if the key weren't set. Version matters: Claude Desktop before 1.15962.0 ignores both this key and the organization's Content capture checkboxes and can send content, while 1.26832.0 or later follows both settings.